**I've got a large refactor ready to merge. Claude Code's `/code-review` came back clean, but I'm still nervous. Is there something more thorough?**

This is the situation `/code-review ultra` is meant for. Run it before merging a substantial change when you want a deeper pass that can catch issues a local review might miss:

```text
/code-review ultra
```

The command starts ultrareview, a research preview feature that has a fleet of reviewer agents explore the change in a cloud sandbox and independently verify each finding. Expect roughly 5 to 15 minutes and about $5 to $25 after any free runs. You need a claude.ai sign-in, and on Amazon Bedrock, Google Cloud's Agent Platform, or Microsoft Foundry the command runs a local review instead.